Ravi runs a small bicycle repair shop, and his hands are usually greasy by mid-morning. He wants to ask Claude for a polite reply to a customer about a delayed part. He has no wish to hear an answer read aloud; he only wants to skip the typing and get written words back.

Claude's dictation feature fits this need. Dictation is typing with your voice: Ravi speaks, his words appear as text in the message box, and Claude replies in text just as it always does. Only the keyboard is replaced, and the rest of the conversation works as before.

He can use dictation on his phone at the workbench or on the shop computer, since it is available on the web, on mobile and in the desktop app. Dictation also understands many languages.